"Save what we have and try a completely different approach" is a request you can give Claude while working in Claude Design, the feature for creating visual work through chat. Claude saves your current project and confirms where it's saved. You can then explore another direction without losing the existing work, and you can easily refer to earlier iterations in the conversation. Claude Design doesn't have version history yet.